A regional sales manager named Tobias spends his mornings clicking through screen after screen to look up a customer, fix a phone number, and then hunt for a settings menu he half remembers. He would rather just say what he needs.

His company keeps its customer data in Zoho CRM, a cloud sales and customer platform, and the Claude marketplace lists a Zoho CRM connector for this situation. According to that listing, the connector gives Claude secure access to the user's CRM, so the user can read, update, and configure it through conversation instead of navigating screens and menus. Tobias would add it with the listing's "Add to Claude" button. He could then ask in plain language to look up the customer, correct the number, or change how the CRM is configured.